While writing an onboarding script for a robotics lab, Hana goes looking for the web address that she should paste in so that Claude Code reaches Mantle, the Amazon Bedrock endpoint that serves Claude models through the native Anthropic API shape. One group in the lab also sends its traffic to a custom address.

For the ordinary case there is no address to paste. Once `CLAUDE_CODE_USE_MANTLE=1` is set, Claude Code builds the Mantle URL from the AWS region, and it resolves that region with the same precedence that it uses for Amazon Bedrock. Her script can simply set `AWS_REGION`.

The group with a custom endpoint or gateway overrides the constructed URL with `ANTHROPIC_BEDROCK_MANTLE_BASE_URL`:

```bash
export CLAUDE_CODE_USE_MANTLE=1
export ANTHROPIC_BEDROCK_MANTLE_BASE_URL=https://your-gateway.example.com
```

If that gateway injects AWS credentials on the server side, the group also sets `CLAUDE_CODE_SKIP_MANTLE_AUTH=1` to turn off client-side authentication.